Claude Fable 5 changed the unit of work that Rakuten's Yusuke Kaji delegated, shifting it from the task to the decision. Before Fable 5, he said, his team had to break work into well-defined chunks for an agent; with it, he could hand over a whole task and run several at once. Anthropic's July 2026 article reports that sign-off became feasible for the first time because the model self-corrected mid-run.